**I've been looking at the Broken Link Checker plugin in the Claude marketplace, and I'm assuming it hands me one long unsorted dump of bad URLs that I then have to investigate myself. Is that about right?**

That isn't how its marketplace listing describes it. According to the listing, Claude groups the dead links by cause, so links that broke for the same reason appear together. For each one, Claude tells you three things: where it is, what is wrong and what to do. The listing describes the overall output as a short list of repairs. So the location, the diagnosis and the suggested action are all part of what Broken Link Checker says you will receive, whether you check a full website or one page.